**Q: Old project files were already searchable before we set up CMEK on Claude Enterprise. Whose key guards those search indexes now?**

Anthropic's key still does. Content that was indexed before your customer-managed encryption key (CMEK) took effect stays under Anthropic's key until that content is updated or deleted. Revoking your key doesn't lock those older indexes.

Existing data follows a similar line: anything written before your key takes effect is encrypted with Anthropic's key rather than yours.

Timing matters here, because your key takes effect up to a day after you add it. Chats and project files added or updated after that point are indexed under your key.